A shared response parser at a telecom provider assumes that every deletion reply has an `id`. It crashed the first time an engineer used it after dropping the field technicians' rule for a company-owned Claude plugin.

In the Plugins API for Claude Enterprise organizations, that rule is an installation setting, and it has no `id` of its own. The reply to `DELETE /v1/organizations/plugins/{plugin_id}/installation_settings/{target}` carries a composite key in its place, made of `plugin_id` and `target`, and its `type` is `plugin_installation_setting_deleted`:

```json
{
  "type": "plugin_installation_setting_deleted",
  "plugin_id": "plugin_01Hq3vX8kZcN2mB7pR4tY9wL",
  "target": { "type": "rbac_group", "rbac_group_id": "rbac_group_01F3xQqQzXyWvUtSrQpOnMlK" }
}
```

That example is for a group. When the organization-wide setting is removed, `target` is `{"type": "organization"}` with no group ID. The parser should key on both fields and branch on `target.type`. The request itself needs an Enterprise Admin API key with `write:plugins`.